An architecture firm's in-house programmer wants drawings that colleagues share in Zoom meetings to appear in a panel of the firm's own Windows app. He needs to know which events his class has to handle.

For Custom UI mode in Zoom Windows Meeting SDK v6.7.2.26830, the interface is `ICustomizedShareRenderEvent`. The partner-built Zoom plugin's Virtual Method Implementation Guide (anthropics/knowledge-work-plugins) lists 3 required methods:

```cpp
class ShareRenderEventListener : public ICustomizedShareRenderEvent {
public:
    void onSharingContentStartReceiving() override;
    void onSharingSourceNotification(unsigned int nShareSourceID) override;
    void onWindowMsgNotification(UINT uMsg, WPARAM wParam, LPARAM lParam) override;
};
```

`onSharingContentStartReceiving` means that the app has started receiving shared content. `onSharingSourceNotification` fires when the share source changes or sharing closes. `onWindowMsgNotification` delivers window messages from the share render's child HWND (its window handle). All three must be implemented, and the guide accepts an empty stub for a method whose functionality is not needed.